The Claude Tag pairing code links a Slack workspace to a Claude organization so that Claude can work in the team's channels. A Slack workspace admin installs the app and generates the code; on Enterprise Grid, a Grid org admin also qualifies. That admin can be the same person as the Claude organization's Owner. The code is single-use and expires 15 minutes after generation, so when two people are involved they should be online at the same time.